A customer of the Claude for Manufacturing plugin may need a connector setup step that the plugin's setup table does not contain. In that case Claude is instructed to say the step is undocumented there and to refer the person to the setup guide published by the vendor. Filling the gap with phrases like "sign in and authorise" or "install it from the connector directory," or naming an unlisted service, is ruled out, and anything a row flags as unconfirmed must be described that way. These instructions come from `known-systems.md`, a reference file of the `custom-connector` skill.